**Gmail connector and Outlook organizations**

Claude's Gmail connector works with email in a Google account: you sign in to Google, and Claude can then search, draft, send and organize that email. It isn't the right choice when an organization uses Outlook for email. In that case the connector to use is Claude's Microsoft 365 connector.